**`rating`: the result that follows from `status`**

`rating` is a security control's result in the Claude Compliance API Security posture response. Its values are `passed`, `failed`, `not_attested` and `descriptive`. It follows from `status`, the field that gives the reason for the result, and each `status` has exactly one `rating`. For example, `exceeds_baseline` is always rated `passed` and `review` is always rated `failed`. The lists are not closed, because more values can be added. Count a control whose `status` you do not recognize by its `rating`, and treat a `rating` you do not recognize as not Passed.